**Can I resize the login popup or change the invite link format in Zoom's Client View? And what else is tucked away in those advanced settings?**

Both can be changed through `ZoomMtg.init()`, the initialization call of the Zoom Meeting SDK Web Client View. `loginWindow` is an object that sets the login popup size and defaults to `{width: 400, height: 380}`. `inviteUrlFormat` is a string holding a custom invite URL format, with `''` as its default. Four more non-boolean options sit alongside them. `helper` is the path to helper.html and also defaults to `''`. `externalLinkPage` names the page for external links, `webEndpoint` is meant for ZFG environments, and `meetingInfo` is an array of strings that says which meeting info to display.